When a Zoom Phone integration is working from a user's call log and needs the voicemail details for it, the request goes through the call log path, with no `{voicemailId}` parameter:

```
GET https://api.zoom.us/v2/phone/users/{userId}/call_logs/{id}/voice_mail
```

The Zoom plugin for Claude, kept in anthropics/knowledge-work-plugins, summarizes this call in its Zoom Phone API inventory as "Get user voicemail details from a call log". The operation ID to look for is `getVoicemailDetailsByCallIdOrCallLogId`.